Transcripts of Claude Managed Agents sessions persist until you delete them, since sessions are stateful resources. That includes sessions working toward an outcome, the beta feature in which an agent revises its work against a described end result. In terms of Zero Data Retention (ZDR), outcomes are classed as not eligible, apart from self-hosted Managed Agents running under Legacy ZDR.